**Q: My instinct is to include a couple of doubters among our first AI pilot users, not only enthusiasts. Does Anthropic's life sciences guide back that up?**

It does. The 90-day pilot roadmap in Anthropic's Enterprise AI Transformation Guide for Life Sciences advises recruiting the first users and champions during Days 1–30, the "Start and scaffold" phase, and says the group should include a few thoughtful skeptics. The recommended recruits are respected scientists and regulatory specialists. The guide adds that these early users should get a direct line to the project team.